The `lint` command (`commands/lint.md`) in the `code-quality` example plugin instructs Claude to run linting checks on a project. The plugin is the standard example in plugin-dev's plugin-structure skill, in anthropics/claude-plugins-official. The command says to detect the project type and installed linters, then run the appropriate ones (ESLint, Pylint, RuboCop, etc.). Issues are to be grouped as critical issues (must fix), warnings (should fix) and style suggestions (optional). Each issue should show its file path and line number, a description, and a suggested fix if one is available.